"Fix software bugs faster with Claude" is an article that Anthropic published on October 28, 2025. It covers two products, the Claude.ai web interface and the Claude Code command line tool, and explains how developers can use them to analyze errors, trace root causes and implement fixes faster. Its central argument is that the hardest part of debugging usually isn't fixing the bug itself but understanding why the code broke in the first place.